**Q: I already ran `ant apply .` in `webhook-demo/` for another webhook-started provider in claude-quickstarts. I think I can skip it for Cloudflare Containers. Correct?**

Correct. The five webhook-started providers share `managed-agents/self-hosted-sandboxes/webhook-demo/`, so the setup runs once whichever you deploy. From that directory, `ant apply .` reads the agent from `agents/webhook-demo.md` and the self-hosted environment from `environments/webhook-demo.yaml`, shows the plan, creates both after you approve, and records their IDs in `claude-lock.json`:

```sh
ant apply .
jq -r '.resources["./environments/webhook-demo.yaml"].id' claude-lock.json
```

The second command prints the `env_...` ID that deployment needs. The one-time setup also includes minting a key for that environment in the Console, under Environments -> the environment -> Keys.